To watch an MCP App render interactive UI in Claude Desktop, a developer can pick a ready-made example by what it shows. For a CesiumJS 3D globe there is Map, and for GLSL shaders compiled and displayed in real time there is ShaderToy. ABC notation with interactive audio playback comes from Sheet Music, while scatter charts and clustering analysis come from Customer Segmentation. All are local servers started with `npx`, published with config snippets for Claude Desktop's configuration file in the MCP Apps repository, `modelcontextprotocol/ext-apps`.